**Q: Khalid Saidi's Sales Navigator Guide plugin has two parts, right? One of them connects to his own domain?**

That's right on both counts. The Claude marketplace listing for Sales Navigator Guide by Khalid Saidi names two items under "What's included." The first is Guide for Sales Navigator, which connects to skills.khalidsaidi.com. The second is `linkedin-sales-navigator`, whose description has Claude explain LinkedIn Sales Navigator from the author's paraphrased notes on its public help articles and assist with prospecting plans, results the user shares and outreach drafts. Together the two make up an independent guide to LinkedIn Sales Navigator that is not affiliated with LinkedIn.